**External key configs in the Claude API: the resource and its paths**

The beta organization part of the Claude API reference includes a group of endpoints called External Keys. They manage external key configs, which are records that belong to the caller's organization and are identified by an ID. Every path in the group starts with `/v1/organizations/external_keys`, and six operations are defined there: create, list, get, update, delete and validate.

Two of the operations address the collection as a whole, so their path carries no ID. A `POST` to the base path creates a new external key config, and the organization making the call is its owner. A `GET` to the same path lists the configs that exist in the caller's organization.

```
POST /v1/organizations/external_keys
GET  /v1/organizations/external_keys
```

The remaining operations address one config, named by the `external_key_id` path segment. Reading and removal share an identical path and differ only in HTTP method:

```
GET    /v1/organizations/external_keys/{external_key_id}
DELETE /v1/organizations/external_keys/{external_key_id}
```

The `GET` form retrieves a single config from the caller's organization by its ID. The `DELETE` form deletes the config and answers with an object named `ExternalKeyDeleteResponse`. That object has a `type` of `"external_key_deleted"`, and its `external_key_id` string field reports the ID of the External Key that was deleted.